# Setting Claude project tags from your own systems with the Admin API

Project tags (beta on Claude Enterprise plans) pair a category such as `cost_code` with a value such as `CC-1042` on a project. The Admin API can apply them programmatically. It is in beta for this purpose, which means paths and names may change.

**What it covers.** The Admin API lists tags, adds values to a tag's list, and sets a project's tags. Creating tags, archiving values, and creating projects are beyond its reach, and it can't yet tag projects on the new version of projects.

**Step 1: get a key.** The Primary Owner creates keys in Organization settings > Organization > API. Give the key the `read:project_tags` and `write:project_tags` scopes. For step 2, also turn on the Analytics API and add `read:analytics`.

**Step 2: find the project's ID.** The Admin API identifies projects by an ID starting with `claude_proj_`, which differs from the ID in the project's URL. List these IDs with:

```
GET /v1/organizations/analytics/apps/chat/projects?date=YYYY-MM-DD
```

The date must be at least one day old. The response contains only projects that had chat activity on that date, so a project missing from the list calls for a date on which it was used for chat.

**Step 3: set the tag.** Send the beta header along with the request:

```
POST /v1/organizations/apps/projects/claude_proj_.../tags
anthropic-beta: ce-project-tags-2026-10-09

{"tags": {"cost_code": "CC-1042"}}
```

The body maps each tag name to the value that the project should hold.